**`APIException` and `APIStatusException`: PHP's pair of base classes, compared**

`APIException` and `APIStatusException` are both base exception classes for Claude API errors in the Anthropic PHP SDK, under `Anthropic\Core\Exceptions`. Python and Ruby have a matching pair named `APIError` and `APIStatusError`. The other three class-based SDKs list a single base class each: `APIError` in TypeScript, `AnthropicServiceException` in Java and `AnthropicApiException` in C#. In the SDKs with two, the standard chain of 404 and 429 clauses continues with the `APIStatus...` class.